**I can't find `Approve` or `RunCustomTool` anywhere in the C# SDK. Which package has them?** *I'm new to Claude Managed Agents and my event loop won't compile.*

No package does: you write both functions. In a Claude Managed Agents (beta) event loop, `Approve` decides whether a paused tool call may proceed, and `RunCustomTool` executes one of your custom tools. Each takes the tool's name and its input, typed as `IReadOnlyDictionary<string, JsonElement>`, which you pass from the event as `call.Name` and `call.Input`. A starting point, with a made-up tool:

```csharp
bool Approve(string name, IReadOnlyDictionary<string, JsonElement> input) =>
    false; // replace with a prompt to a person or your own rule

string RunCustomTool(string name, IReadOnlyDictionary<string, JsonElement> input) =>
    name == "get_time" ? DateTime.UtcNow.ToString("O") : throw new ArgumentException(name);
```

Deny when nobody is watching the run, and never allow every paused call.